**One of my custom tools returns `tool_reference` blocks and it's slow. I'd like to make it async like the others. Any catch?**

Yes: those blocks can't travel the async route. With async tools on the Claude API, a running result (the first answer, with `"status": "running"`) and a late result (output sent afterward for the same `tool_use_id`) follow the same `content` rules as any `tool_result` block, with a single difference. Neither can contain `tool_reference` blocks.

For a call that returns them, skip the running result. Let the tool finish, then send the blocks in one final result as the call's first result. Nothing in a tool's definition marks it as async, so your other slow calls can still get running results.